Claude in Chrome safety check logs are the basic records that Anthropic retains when the Claude in Chrome browser extension checks website addresses against Anthropic's site safety list. They contain four things: the user's account ID, the IP address, the timestamp of the request, and the user's OS/Chrome version. No URL, page content, or prompt content appears in these logs.